**Recipe: trying several models against one stored agent**

Goal: compare models on the same task in Claude Managed Agents without editing the agent, the stored configuration that sessions reference by ID.

*Before starting.* The feature is in beta (header `managed-agents-2026-04-01`) on the Claude API, Claude Platform on AWS, Claude Models on Google Cloud (Anthropic managed) and Amazon Bedrock. Some agent-setup behavior is different on Amazon Bedrock.

*Step 1: pick candidates from the supported IDs.*

- Sonnet: `claude-sonnet-5-6`, `claude-sonnet-5-5`, `claude-sonnet-5`, `claude-sonnet-4-6`
- Haiku: `claude-haiku-5-5`, `claude-haiku-4-5-20251001`
- Opus: `claude-opus-5-6`, `claude-opus-5-5`, `claude-opus-5`, `claude-opus-4-8`, `claude-opus-4-7`, `claude-opus-4-6`, `claude-opus-4-5-20251101`
- Mythos: `claude-mythos-5-2`, `claude-mythos-5-1`, `claude-mythos-5`, `claude-mythos-preview`
- Fable: `claude-fable-5-2`, `claude-fable-5-1`, `claude-fable-5`

*Step 2: record the baseline.* An agent created with a bare model string gets defaults for the model fields it omitted, and the create response shows them. For `"claude-opus-5-6"` the response holds:

```json
{"id": "claude-opus-5-6", "effort": {"type": "medium"}, "speed": "standard"}
```

*Step 3: override one setting per trial.* A session may override `model`, `system`, `tools`, `mcp_servers` and `skills`, and the stored agent is untouched in each case. For a model comparison, override `model` alone so that the prompt and capabilities stay constant.

*Step 4: state the effort level in every override.* The override takes the place of the agent's entire `model` object, and the agent's `effort` is not carried over. A trial of `claude-opus-5-5` at the baseline's level therefore uses this `model` object:

```json
{"id": "claude-opus-5-5", "effort": "medium"}
```